**Worked example: from an empty script to a Claude Managed Agents trace (Python)**

This script provisions everything programmatically, as a one-time setup run would. It needs the SDK, installed with `pip install anthropic`. Managed Agents calls live under `client.beta`.

```python
import anthropic

client = anthropic.Anthropic()

environment = client.beta.environments.create(
    name="my-dev-env",
    config={
        "type": "cloud",
        "networking": {"type": "limited", "allow_package_managers": True, "allow_mcp_servers": True},
    },
)

agent = client.beta.agents.create(
    name="Coding Assistant",
    model="claude-opus-5-6",
    tools=[
        {
            "type": "agent_toolset_20260401",
            "default_config": {"enabled": True, "permission_policy": {"type": "auto"}},
            "configs": [
                {"name": "web_fetch", "enabled": False},
                {"name": "web_search", "enabled": False},
            ],
        },
    ],
)

session = client.beta.sessions.create(
    agent={"type": "agent", "id": agent.id, "version": agent.version},
    environment_id=environment.id,
    async_tools={"type": "enabled"},
)
print(session.id, session.status)
print(f"Trace: https://platform.claude.com/workspaces/default/agents/sessions/{session.id}")
```

Three objects come back. The cloud environment has limited networking that permits package managers and MCP servers, and its `id` starts with `env_`. The agent uses the model `claude-opus-5-6` and the `agent_toolset_20260401` toolset, with web fetching and web search disabled. The session ties the two together: it names the agent by ID and version, names the environment through `environment_id`, and enables `async_tools`. Its `id` and `status` attributes are readable straight away.

The last line builds a link to the session's trace on platform.claude.com. The path segment `default` stands for the Default workspace. When the API key belongs to another workspace, put that workspace's ID in its place.

Later runs should skip `agents.create` and reuse the saved agent ID.